**Q: All my tool definitions fit in the context window with room to spare, so tool count shouldn't matter. Why would I bother with search at 80 tools?**

Fitting is one concern, and choosing correctly is another. Tool selection accuracy, meaning how reliably the right tool gets picked, degrades once more than 30–50 tools are available. At 80 tools you're beyond that range regardless of spare context. The tool search tool on Claude Platform addresses this on Claude 4.5 and later models by loading a small, focused set of relevant tools when they're needed, so the model chooses among a few good candidates. That approach keeps selection accuracy high even when the full catalog runs to thousands of tools.